Reliable docket research, case monitoring, and workflow integration are the three needs of legal teams that one Claude marketplace plugin says it was built to serve. That plugin is Bloomberg Law, and the statement about its intended users comes from its own listing, which adds that these functions are powered by Bloomberg Law. It works with federal and state court dockets.